Choosing how to draw a SOX sample depends on the kind of control. A periodic control is sampled at fixed intervals beginning at a random start point, with every sub-period represented, which is called systematic selection. A transaction-level control is by default sampled using random numbers, with the picks covering the whole testing period, which is called random selection. Both rules appear in sox-testing, a skill in Anthropic's Finance & Accounting plugin.